A small importer of ceramic tiles keeps asking Claude about shipping conditions, then opens a dozen browser tabs to check whether the answers still hold this month. Web search in Claude removes most of that second step. With it enabled on a supported model such as Sonnet 5.5 or Opus 5.5, Claude searches the internet and adds real-time data to what it already knows, so decisions rest on current information.

She turns it on by clicking the "+" button in the lower left corner of the chat window and selecting "Web search." In the new Claude experience there is no toggle, and Claude searches when it helps. On a Team or Enterprise plan, an Owner or Primary Owner must first enable the feature for the workspace. For critical decisions, she should still cross-reference the cited sources and rely on authoritative ones.